Comparing vendors, getting a vendor's profile, and resolving a vendor each have a dedicated tool for Claude users working with Ramp's corporate spend data. The names are `ramp_rate_compare_vendors`, `ramp_rate_get_vendor_profile`, and `ramp_rate_resolve_vendor`. Together they are the vendor tools for Ramp Rate, the dataset on vendor adoption, pricing, and switching trends, and they come with the Ramp Data MCP listed in the Claude marketplace.